**How the Slack × Claude Managed Agents bridge routes a reply**

Claude Managed Agents are agents that Anthropic runs on a developer's behalf, with server-side sessions, sandboxed tools and an event stream that an app consumes. The Slack × Claude Managed Agents quickstart, found at `managed-agents/slack` in the anthropics/claude-quickstarts GitHub repository, pairs them with Slack. A user writes an `@mention` of the agent, and the answer appears in-thread.

The program that sits between Slack and Anthropic is called the bridge, and it works in two separate halves.

The inbound half begins when the mention reaches the bridge's `/slack/events` route. The bridge calls `sessions.create`, attaches routing metadata to the new session and returns a 204. Claude then runs to idle on Anthropic infrastructure.

The outbound half begins when the `session.status_idled` event arrives at a second route, `/managed-agents/webhook`. The bridge calls `sessions.retrieve`, reads the session's metadata and delivers the reply with Slack's `chat.postMessage`.

Something has to tell the outbound half where the reply belongs, and in this design it is the session itself. Its `metadata` carries two values:

- `slack_channel`
- `slack_thread_ts`

These values are the only routing state in the system, which makes the bridge stateless. It has no database, and it keeps no mapping table that links sessions to Slack threads. The destination that was attached at `sessions.create` comes back out at `sessions.retrieve`.